**Four path mix-ups to avoid in the Claude Platform Skills API**

The Skills API stores skills and the versions of each skill. Its paths share the `/v1/skills` prefix, which makes a wrong path easy to type. Below, `{id}` is a skill ID and `{version}` is one version of that skill.

**1. Using the bare collection path for one skill.** `/v1/skills` takes two methods: `POST` for Create Skill and `GET` for List Skills. A `GET` there returns a listing. For a known skill, add its ID and call `GET /v1/skills/{id}`, which is Get Skill.

**2. Putting an ID in the path to create a skill.** Creation belongs to `POST /v1/skills`. The operations on `/v1/skills/{id}` are Get Skill, with `GET`, and Delete Skill, with `DELETE`.

**3. Addressing a version without its skill.** A single version lives at `/v1/skills/{id}/versions/{version}`, and both placeholders have to be filled. Code that stores only the version cannot build this path. With both values, `GET` performs Get Version and `DELETE` performs Delete Version.

**4. Cutting the path short on a delete.** The API has two delete operations:

```
DELETE /v1/skills/{id}
DELETE /v1/skills/{id}/versions/{version}
```

The first line targets the skill. The second targets one version. Suppose a developer wants to withdraw one faulty version of `skill_abc123`. If the developer's code drops the `/versions/{version}` suffix, the request becomes Delete Skill, which is a different operation on a different resource. Check that the suffix is present before sending a version delete.